**Welcome note to a new teammate: where our chat backend sets cache markers**

Hi Priya,

Our assistant calls `claude-opus-5-6` through the Claude Messages API with explicit cache breakpoints, which are `"cache_control": {"type": "ephemeral"}` markers placed on individual blocks. For background, read the prompt caching recipe in the Claude Cookbook (https://platform.claude.com/cookbook/misc-prompt-caching), which has detailed examples and best practices for beginners.

You will notice that only the final entry of our `tools` array has a marker. That is intentional: the marked tool and every tool defined before it are cached as a single prefix. To confirm it works, watch `usage`. The token count of all tool definitions appears in `cache_creation_input_tokens` on the first request, and the same tokens move to `cache_read_input_tokens` on later requests within the cache lifetime.

For the conversation itself we mark two places: the text block of the long system prompt, and the last text block of the newest user message. Earlier user and assistant turns carry no marker. This JSON fragment shows both:

```json
{
  "system": [
    {"type": "text", "text": "...long system prompt",
     "cache_control": {"type": "ephemeral"}}
  ],
  "messages": [
    {"role": "user", "content": [
      {"type": "text", "text": "Hello, can you tell me more about the solar system?"}]},
    {"role": "assistant", "content": "Certainly! The solar system is..."},
    {"role": "user", "content": [
      {"type": "text", "text": "Good to know."},
      {"type": "text", "text": "Tell me more about Mars.",
       "cache_control": {"type": "ephemeral"}}]}
  ]
}
```

In that last message the marker goes on the second block, because it is the final one.